**Reviewing our summarizer for a Claude Fable 5.1 agent that compacts history in our own code. Is there a checklist to compare it against?**

Anthropic's recommended client-side compaction instruction makes a good one. It requests a summary wrapped in `<summary></summary>` tags, sufficient for a new context window to continue without repeating work, and lists six things to keep:

1. Problems that arose and how they were handled.
2. Options raised, tried, or set aside, with reasons.
3. Requests, decisions, agreements, things ruled out, preferences, constraints, and boundaries, stated exactly.
4. The current state of things.
5. Whatever remains open, promised, or expected next.
6. Details hard to reconstruct, kept exact: names, numbers, dates, wording, links, or references.

Server-side compaction already gives the model this kind of direction.